**How to prepare and run `/draft-offer`**

These steps cover `/draft-offer`, the command in Anthropic's HR plugin (`human-resources`, from the `anthropics/knowledge-work-plugins` repository) that produces a full offer letter for a new hire, with compensation details and terms.

1. Install the plugin with these two commands:

```bash
claude plugin marketplace add anthropics/knowledge-work-plugins
claude plugin install human-resources@knowledge-work-plugins
```

2. Collect the six inputs that the command asks for:
   - **Role and title** identify the position.
   - **Level** is a grade such as Junior, Mid, Senior or Staff.
   - **Location** is where the person will be based.
   - **Compensation** covers base salary, equity and, if applicable, a signing bonus.
   - **Start date** is when the person should begin.
   - **Hiring manager** is the person the new hire will report to.

3. Give the location some thought before you answer. The skill asks where the hire will be based because the location affects both compensation and benefits.

4. Note one detail from the candidate's interviews. The skill's tips advise personalizing the letter by referencing something from the interview process, which makes it warm.

5. Run the command. Its usage form is shown below, and its argument hint, `<role and level>`, indicates that the role and level go in place of `$ARGUMENTS`.

```
/draft-offer $ARGUMENTS
```

6. Continue even if some inputs are undecided. When details are missing, the skill instructs Claude to help you work through them. In the skill's words: "If you don't have all details, I'll help you think through them."